Claude Opus 5.5 has a 1M token context window by default, a maximum output of 128K tokens, and always-on adaptive thinking. The context window is the amount of text, counted in tokens, that the model can work with at once, while the output maximum caps the length of what it generates. Because adaptive thinking is always on, thinking cannot be turned off on Opus 5.5, and its depth is set with `effort`.